# Worked example: a $25 cap on a Managed Agents session (Rust SDK)

A team wants one Claude Managed Agents session (beta) to have a spending cap of twenty-five dollars. In the Rust SDK that cap is called a budget, and it takes three moves: express the sum as a monetary amount, wrap it as a limit, and attach it to the parameters that create the session.

The unit comes first. A budget amount is a string counted in cents, so twenty-five dollars is 25 × 100 = `"2500"`. By the same arithmetic, `"500"` is $5, and writing `"25"` would set a cap of a quarter of a dollar.

```rust
use anthropic::types::beta::sessions::{BetaManagedAgentsBudget, SessionCreateParams};
use anthropic::types::beta::{BetaCurrency, BetaMonetaryAmount};

let cap = BetaMonetaryAmount::builder().amount("2500").currency(BetaCurrency::Usd).build();
let params = SessionCreateParams::builder()
    .agent(&agent_id)
    .environment_id(&environment_id)
    .build()
    .budget(BetaManagedAgentsBudget::limit(cap));
let session = client.beta().sessions().create(params).await?;
```

Notice the two `use` lines. `BetaMonetaryAmount` and `BetaCurrency` come from `anthropic::types::beta`, whereas `BetaManagedAgentsBudget` and `SessionCreateParams` come from its `sessions` module, which is also the home of `BetaManagedAgentsSessionAsyncToolsParams`.

`BetaManagedAgentsBudget::limit(cap)` turns the amount into the value that `.budget(...)` accepts. Timing matters as much as the unit: a session that was created without a budget cannot be given one later. The team has to settle on the figure before `client.beta().sessions().create(params)` runs, because the `SessionCreateParams` passed to that call is where the cap is set. The call returns the new session, whose `id` field identifies it.